**Anatomy of a Claude Code subagent file**

A subagent in Claude Code is a specialized assistant that handles a delegated task in its own context window. Its definition is a Markdown file in two parts. YAML frontmatter sits between `---` markers at the top and holds metadata and configuration. Everything after the closing `---` is Markdown that becomes the system prompt. This file is saved as `.claude/agents/code-reviewer.md`:

```markdown
---
name: code-reviewer
description: Reviews code for quality and best practices
tools: Read, Glob, Grep
model: sonnet
---

You are a code reviewer. When invoked, analyze the code and provide
specific, actionable feedback on quality, security, and best practices.
```

Of the four frontmatter fields shown, `name` and `description` are the only required ones. The `tools` and `model` lines are optional, as is every other field, so a two-field header is a valid configuration.

The body matters because of what the subagent does not get. When Claude delegates to `code-reviewer`, the subagent receives the two sentences in the body as its system prompt, along with basic environment details such as the working directory. The Claude Code system prompt is not passed along, so the body should not lean on instructions that appear only there.

Field names made of several words are written in camelCase, as in `maxTurns` and `disallowedTools`. The spelling has to match exactly. Claude Code ignores a field that it doesn't recognize and reports no error, which means a line such as `max_turns` has no effect on the subagent.